**Q: If I close the matter I'm currently working in, the litigation-legal plugin drops me back to practice level, correct?**

Correct. In Anthropic's litigation-legal plugin, `/litigation-legal:matter-workspace close <slug>` runs in order: it confirms that `matters/<slug>/` exists, appends a "Closed" entry with today's date to that matter's `history.md`, and moves the folder from `matters/<slug>/` to `matters/_archived/<slug>/`. The final step is conditional. When the closed matter was the active one, the `Active matter:` line in the practice-level CLAUDE.md is set to `none — practice-level context only`. That reset applies only in this case, so closing some other matter does not trigger it. The files are archived rather than deleted.